`BetaRequestMcpServerUrlDefinition` belongs to `Anthropic.Models.Beta.Messages`, the beta-endpoint namespace of the Anthropic C# SDK for the Claude API. Its neighbors there include `BetaMessage`, the context-editing configs and the compaction configs. Since these are beta-endpoint types, code uses them with `client.Beta.Messages.*` rather than with `client.Messages.*`, and the request is the `MessageCreateParams` from the same beta namespace.

```csharp
using Anthropic.Models.Beta.Messages;
// BetaRequestMcpServerUrlDefinition, BetaMessage,
// context-editing configs, compaction configs
```